**Comparison: feature areas and tool names in the Pliant connector for Claude**

The Claude marketplace listing for Pliant, a corporate card and spend management platform, describes its connector in two ways. One is a set of six key feature areas, named Spending, Receipts, Transactions, Accounting, Cards, and Members and teams. The other is a list of tools, the named actions available to Claude. The table sorts many of those tool names by subject.

| Subject | Tools listed |
|---|---|
| Cards and approvals | `approve_card_request`, `approve_limit_change_request`, `assign_card_project`, `assign_card_team`, `claim_card_copilot` |
| Teams and members | `create_team`, `add_team_members`, `assign_project_team`, `demote_team_managers`, `deactivate_member`, `deactivate_team`, `delete_teams` |
| Transactions and accounting | `attach_receipt`, `code_transaction`, `create_accounting_dimension`, `delete_accounting_dimension` |
| Custom fields | `create_custom_field`, `create_custom_field_option`, `deactivate_custom_field`, `deactivate_custom_field_option`, `delete_custom_field`, `delete_custom_field_option` |

The feature descriptions state what a user can accomplish, and the tool names are the exact identifiers. Members and teams shows the difference. As a feature area, it lets a user invite members, update them, and organize teams and budgets in Pliant. The tool names go into finer detail and cover creating a team, adding members to it and demoting team managers.

Deactivation and deletion appear under separate names. Teams have both `deactivate_team` and `delete_teams`, and custom fields and their options each have a deactivate tool and a delete tool.